**Is there an Anthropic example that lets Claude drive a web browser? Could I ship it as it is?**

There is one, but you should not ship it. The Browser Automation Demo with Claude lives in the `browser-use-demo` directory of Anthropic's `claude-quickstarts` repository on GitHub. It is a reference implementation for building browser automation with Claude, and it uses Playwright to control the browser. The demo runs in a container and gives you a Streamlit interface that shows how to let Claude navigate websites, interact with DOM elements (the elements that make up a page's structure), extract content and fill in forms. Its README states that it is "Not for production use" and that it exists for learning and development purposes only, so treat it as something to study and experiment with.